Microsoft Foundry comes in two hosting options, and fast mode (Claude's faster inference configuration) covers different models in each:

| Hosting | API | Models with fast mode |
| --- | --- | --- |
| Microsoft Foundry (hosted on Azure) | Messages API | Claude Opus 5.5 |
| Microsoft Foundry (hosted on Anthropic) | Messages API | Claude Fable 5.2, Claude Mythos 5.2 |

The status is "available" in both cases. Requests omit `speed` and go to a deployment of the fast mode model, whose model ID ends in `-fast`.